While writing a desktop agent host, Tomasz had already built a parser for the catalog of instruction packages an MCP server sends. He was about to write a second parser for single-package lookups.

One parser is enough. In the MCP Skills Extension (SEP-2640, created 2026-04-23), `skills/list` enumerates a server's Agent Skills and `skills/get` returns one. The `skill` object in a `skills/get` result is identical in shape and meaning to a `skills/list` entry, with the same `uri`, `frontmatter` and `resources` fields under the same rules. A result, shortened here to one file, looks like this:

```json
{
  "resultType": "complete",
  "skill": {
    "uri": "skill://pdf-processing/SKILL.md",
    "frontmatter": {
      "name": "pdf-processing",
      "description": "Extract, fill, and assemble PDF documents",
      "metadata": { "version": "2.1.0" }
    },
    "resources": [
      {
        "uri": "skill://pdf-processing/SKILL.md",
        "digest": "sha256:d5e6f7a8...",
        "size": 5120
      }
    ]
  }
}
```

Each `resources` item gives a file's `uri`, its SHA-256 `digest` and its `size`.